A backend engineer loops over a user's multiple selections from an agent's clarifying question, and his log prints single characters where he expected whole choices.

He is iterating over a string. In the Claude Agent SDK for Python, the built-in `AskUserQuestion` tool has an `answers` field that maps each question's text to an answer string. On input, the permission system populates it. When a question has `multiSelect` set to true, its answer is a comma-joined string of the selected labels. A list of labels is accepted on input and coerced to that same form, so the output in `UserMessage.tool_use_result` holds strings. To recover the individual labels, he splits on commas.

```python
answer = result["answers"]["Which databases should be migrated?"]
labels = [part.strip() for part in answer.split(",")]
```